Between its opening and closing instructions, the `<use_parallel_tool_calls>` system prompt gives Claude 4 and later models concrete cases of parallel tool use, meaning multiple tool calls in a single response:

```text
For example, when reading 3 files, run 3 tool calls in parallel to read all 3 files into context at the same time. When running multiple read-only commands like `ls` or `list_dir`, always run all of the commands in parallel.
```

This is the stronger system prompt, recommended if the default isn't sufficient.